**Models that work with Managed Agents permission policies**

*We still run a few agents on `claude-opus-4-6` and `claude-sonnet-4-6`. Do we have to move to the newest models to get tool-call permission policies?*

You don't. Both of those models are supported. Permission policies in Claude Managed Agents (beta), which control which tool calls can run, work with these models:

- **Fable:** `claude-fable-5-2`, `claude-fable-5-1`, `claude-fable-5`
- **Mythos:** `claude-mythos-5-2`, `claude-mythos-5-1`, `claude-mythos-5`, `claude-mythos-preview`
- **Opus:** `claude-opus-5-6`, `claude-opus-5-5`, `claude-opus-5`, `claude-opus-4-8`, `claude-opus-4-7`, `claude-opus-4-6`, `claude-opus-4-5-20251101`
- **Sonnet:** `claude-sonnet-5-6`, `claude-sonnet-5-5`, `claude-sonnet-5`, `claude-sonnet-4-6`
- **Haiku:** `claude-haiku-5-5`, `claude-haiku-4-5-20251001`